**Q: How did someone with no coding background keep control of what Claude Code was building for MaestrIA, security included?**

Benjamin Torralbo described his role as site foreman, overseeing Claude's technical execution on MaestrIA, his home repair diagnostics app from the Built with Opus 4.7 Claude Code hackathon. The design work came first. "Before writing any feature, I asked Claude Code to design the specs, the staged action plan, and the security model: input sanitization against prompt injection, rate limiting, origin validation, and Zod schemas as the single source of truth," he said. Once features were being written, he reviewed each of them diff by diff.